**Operation objects in `executeWithDegradation`**

An operation object, in the `executeWithDegradation` pattern from the Zoom plugin's authorization-patterns reference, describes one step in a chain of Zoom API calls. It has four fields: a `name`, a `required` boolean, a `requiredScopes` array, and an async `execute` function that receives the token and the previous results. When the token holds the needed scopes, the step runs and its output is stored as `{ name, success: true, data: result }`, where later steps can read it.

```javascript
const result = await op.execute(accessToken, results);
results.push({ name: op.name, success: true, data: result });
```